Working almost entirely in a terminal, a freelance infrastructure consultant who holds admin rights for a client wants to set up a new place for the client's monitoring data without opening a browser. He needs the exact sign-in step.

The ant CLI covers this. To add, change or delete a telemetry destination (a place that receives telemetry data) through the ant CLI, an admin signs in by running:

```
ant auth login --admin --profile otel-setup
```

He has to run it as an admin. The sign-in matters because, as Anthropic's Claude changelog announced on December 16, 2026, Console API keys can now only view and test telemetry destinations, and that limit applies to Admin API keys as well. The other two routes for making changes are OpenTelemetry settings in the Console and a service account's `org:admin` token.